**Scripting a checklist around privileged `ant` logins. What's the rule for which profile to leave active at the end?**

In the Anthropic CLI, a login that names a profile makes it active, so the checklist needs a step before and a step after. Before the login, run `ant profile list` and note the profile marked with `*`. After it:

1. Run `ant profile activate <profile>` with the profile that was marked.
2. If none was marked, or the privileged profile itself was, activate another profile from that list.
3. Only if no other profile exists, run `env -u ANTHROPIC_BASE_URL ant auth logout --all`.

The third option removes every profile and credential, which is why it is reserved for that last case. If Claude Code's sandbox refuses one of these commands, the user can type it after `!`.